Readers looking for opinions about the direction of AI, offered by the builders and leaders working out what comes next, can find them grouped in one place on claude.com. That collection is called Perspectives, and its address is claude.com/resources/perspectives. Among its articles, Asana's Chief Product Officer Arnab Bose describes how Asana runs AI agents as teammates, and Block's Head of AI Capabilities Bradley Axen explains how his team evaluates new large language models.